At a biotech lab, data engineer Amara already signs in with the `gcloud` command-line tool and reaches Claude through Google Cloud. She wants to see the skill list from her terminal and is unsure where the project and workspace belong in the request.

For the Anthropic-managed offering on Google Cloud, both belong in the URL path, and a gcloud access token authenticates the List Skills call:

```bash
curl https://claude.googleapis.com/v1/projects/$ANTHROPIC_GOOGLE_CLOUD_PROJECT/locations/global/workspaces/$ANTHROPIC_GOOGLE_CLOUD_WORKSPACE_ID/invoke/v1/skills \
    -H 'anthropic-version: 2026-10-21' \
    -H "Authorization: Bearer $(gcloud auth application-default print-access-token)"
```

The host is `claude.googleapis.com`. The path names the project, then `locations/global`, then the workspace ID, and ends with `/invoke/v1/skills`. Amara sets `ANTHROPIC_GOOGLE_CLOUD_PROJECT` and `ANTHROPIC_GOOGLE_CLOUD_WORKSPACE_ID` first. The command `gcloud auth application-default print-access-token` supplies the bearer token for the `Authorization` header.